The Prior Authorization Decision Rubric is the file `references/rubric.md` inside the Prior Authorization Review Skill, a Claude Code skill in Anthropic's anthropics/healthcare GitHub repository. It holds the decision rules that the skill uses to generate one of three recommendations on a prior authorization request: APPROVE, PENDING or DENY. Near the top, it instructs Claude: "Before making any decision, always read this file first to understand the current policy." The skill's README states that these recommendations are drafts only, and that the payer organization remains fully responsible for all final authorization decisions.